**Q: Can the old Argo CD Application just sit there unused after an MCP tunnel compromise in Claude Enterprise? I'd rather not touch it.**

It can't be left idle. If you don't reuse the Application, delete it, because automated sync brings the Deployment back.

The alternative is to reuse it for the replacement tunnel. In that case keep its name, which is safe to reuse because its stack is stopped, and make the changes for the new tunnel in the Application: `tunnel.id`, `tunnel.domain`, and `tunnel.connectTokenSecret` set to the new token's Secret. If the old tunnel's banner said "This is a beta tunnel," its Helm values aren't reused, and the replacement starts from a new `values.yaml`.